**Tracing the order workflow but leaving a batch of test prompts out (Ruby)**

Imagine a Ruby app whose order workflow calls the Claude API and should be traced with OpenTelemetry, while a helper that fires off test prompts would only clutter the output. Build one Anthropic SDK client for each job. The workflow's client gets a settings hash, the helper's client gets `false`, and the constructor option that accepts either value is `open_telemetry:`.

```ruby
# order workflow: tracing configured
client = Anthropic::Client.new(open_telemetry: {tracer_provider: OpenTelemetry.tracer_provider, traces: {content_mode: :content}})

# test prompts: tracing off
quiet_client = Anthropic::Client.new(open_telemetry: false)
```